**Why a recap can disappear after a Claude settings change**

A user who no longer sees their monthly recap in Claude may have recently switched memory off. In the legacy memory experience, which remains in use at a few Team and Enterprise organizations, disabling memory has a side effect beyond stopping Claude's use of remembered context: it also hides the monthly recap. Anyone who wants to keep seeing the recap should know this before clicking the memory toggle off.